An engineer who maintains a firm's trade execution systems would like help tracking down execution problems, yet he does not want an automated helper changing live systems or sitting where delays matter. Anthropic's guide "The AI investment firm" covers this with the control that agents stay out of production paths. Agents that investigate execution problems work with read-only access, so they can look but cannot change anything. They also stay out of the latency-critical path, the part of the system where timing is critical. When an agent arrives at a fix, the guide has it proposed as a pull request, a suggested code change, for an engineer to review. The engineer gets the investigation and a proposed change, and the review remains with him.